# Questions Administrators Ask About Claude Science in Claude

**Can members still use the Claude Science desktop app?**
No. The standalone app has closed. Claude Science now lives in Claude and is available to turn on there.

**What should former app users do with their work?**
They can add it to Claude at claude.ai/move-claude-science.

**Which seat did the desktop app use?**
It used the same seat as the rest of claude.ai. Its usage counted just as Claude Code and Cowork usage does.

**At what point does a chat start producing Claude Science spend?**
The trigger is Claude using a tool or skill from the Claude Science plugin. From then on, the rest of that reply is Claude Science spend. Plugin use counts as Chat or Cowork spend instead if it happened before December 18, 2026, or if the organization has restrictions such as HIPAA or customer-managed encryption keys.

**Does one use of the plugin turn the whole chat into Claude Science spend?**
It doesn't. A reply that makes no use of the plugin is Chat or Cowork spend, even when other replies in that chat do use it.

**Which per-member fields report messages and skills?**
On Enterprise plans, the Claude Enterprise Admin API provides both in its `science_metrics` object. `message_count` gives the number of messages sent in Claude Science sessions, and `skills_used_count` gives the total number of skill invocations in them. Plugin use in Claude raises skill counts, while message counts reflect only the standalone app.